# A conversation about running an EFS workspace day to day

Priya had just joined the platform team, and Tomas was explaining their workspace on Claude Models on Google Cloud (Anthropic managed), which uses the beta Enterprise Frontier Safeguards (EFS).

"Who looks at Safety Cases?" she asked.

"We do. Saving the workspace with our bucket turned off Anthropic Human Review, which is never on with EFS. Once that took effect, the small, specialized team at Anthropic stopped reviewing our new prompts and responses. We have 7 days to respond to a Safety Case, counted from when Anthropic sends it, so we monitor the bucket."

"Could we swap that bucket for one in a different project?"

"We'd have to ask our Anthropic account team first. As soon as a workspace used it, the bucket became tied to this organization. We treat that as permanent, and the storage destination can't be deleted. It was a new Google Cloud Storage bucket for this organization alone. An organization that already has a bucket is allowed to use it."

Priya asked whether Cloud Audit Logs would show a change to those settings.

"Some changes on the Claude Console's Data retention page aren't recorded there," Tomas said. "It leaves out changes to storage destinations and to the policy for new workspaces. It also leaves out changes to a workspace's storage, key, or Anthropic Human Review."

"Is there anything that has to stay on?"

"The Compliance API. We checked its toggle on the Compliance page, platform.claude.com/data-controls/compliance, before sending any requests. A request sent while it's off might not have a Transcript, even after it's turned on."